**A failing setup script, and plugins in scheduled runs**

A setup script that exits with an error no longer prevents a session from starting, for cloud sessions opened from the web, desktop or mobile apps. Plugins that a user has enabled on their claude.ai account are loaded when a scheduled task runs in Anthropic's cloud. These two cloud session changes are part of Claude Code version 2.1.314.